A Claude Tag Bundle can still have its old instructions after an update that set them to `null`. Some clients drop null fields before sending, so the beta Claude Tag API (Claude Enterprise organizations only) sees no field at all and leaves the instructions alone. The way around this is to send Update Bundle an empty string as `instructions`, written `Instructions` in C# and Go.

```json
{"instructions": ""}
```